Outcome chaining is how a Claude Managed Agents (beta) session handles more than one graded goal. An outcome pairs a description of the desired result with a rubric, and a session supports only one at a time. To chain them, wait for the terminal `span.outcome_evaluation_end` event of the current outcome, then send a new `user.define_outcome` event. The outcomes run in sequence within the session, never side by side.